**Worked examples: three prompts for the Greenhouse connector**

The official Greenhouse MCP server connects Claude to an entire Greenhouse recruiting workspace. Its listing in the Claude marketplace says that it has more than 150 tools for searching, analyzing and updating hiring data in plain language, and it suggests three prompts to try.

**Example 1: a search**

"Which candidates for the backend engineer role have been in Onsite for more than two weeks?"

This question names a role, a stage called Onsite and a length of time. It asks Claude to find candidates and changes nothing.

**Example 2: a summary**

"Summarize the scorecards for Priya's final round"

Here the request falls in the interviews and scorecards area. Claude can read scorecards and their answers through the server, and it can create them too. The same area lets Claude schedule and update interviews and see interviewers and interview kits.

**Example 3: an update**

"Create an opening for the new Design Lead role in our London office."

The third prompt writes to the workspace, asking for a new opening in a specific office. Openings belong to the jobs and job posts area, where Claude can create and update jobs, openings, hiring teams and job posts, with post locations included. In that area Claude can also review each job's interview plan and job boards.

None of the three prompts names a tool. Each describes the wanted result in ordinary words.